A follow-up mailer at a solar installer sends "was this you?" notes to whoever made a change in the company's Claude organization. It crashes on certain records where the email key exists but holds nothing.

Those records in the Compliance API Activity Feed have `actor.type` set to `anthropic_actor`, meaning Anthropic acted on the organization, for instance through internal tooling. Their `email_address` is `null` every time. The field is there only so the shape matches `user_actor`, the type for signed-in users; Anthropic operators are not identified by individual email. No address is waiting to be recovered, so the mailer should skip these events:

```python
if activity["actor"]["type"] == "anthropic_actor":
    recipient = None
```

Testing for the key's presence is not enough in this Python code, since the key is present with a null value.